**Reacting to a dropped or closed Zoom Video SDK connection**

A closed connection and a reconnecting one get different treatment in the web example that the Zoom plugin for Claude calls the Session Join Pattern. Resources are cleaned up only when `payload.state` is `'Closed'`, after `payload.reason` has been logged. When the state is `'Reconnecting'`, the app writes a log line and does not run cleanup. Both cases are handled in the Zoom Video SDK client's listener for the `connection-change` event.

```javascript
client.on('connection-change', (payload) => {
  console.log('Connection state:', payload.state);
  if (payload.state === 'Closed') {
    console.log('Disconnected. Reason:', payload.reason);
    cleanup();
  }
});
```